The speed note, which the API appends to the system prompt for Claude Opus 5.6, can't be switched off. It is a short statement of the model's approximate writing speed, and no request parameter removes it. Omitting the system prompt doesn't avoid it either, because the model still receives the note. A visible side effect is that Claude Opus 5.6 might mention its speed or repeat the note.